**`org_library_submission_created`**

`org_library_submission_created` is an activity type in the Compliance API feed, `GET /v1/compliance/activities`. It records that a member submitted one of their own skills or plugins for publication into the organization library. The record includes `library_submission_id`, which identifies the submission, and `source_kind`, whose value is "plugin", "skill" or "unspecified". It also includes `source_plugin_id`, the member's own skill or plugin that was submitted, and `source_plugin_version_id`, the exact version that was submitted.